A 576-line file named PORTING.md served as the rulebook for Bun's Zig→Rust port. Anyone looking for a completed translation rulebook at production scale is pointed to that file by the Claude Code Migration Kit. The kit's own template, `templates/RULEBOOK.md`, says that its shape "is that document, generalized," with placeholders for whichever source and target languages a team is working with.